Two short pages in Leila's help center leave readers hanging. A brief question-and-answer page about webhook notifications stops before the full procedure, and a page announcing a chart-loading bug never says where to find the temporary fix. Leila edits help content and wants to connect these pages properly.

The `/kb-article` skill in Anthropic's customer-support plugin (knowledge-work-plugins repository) gives advice for both. An FAQ article, a quick answer to a common question, should link to a detailed article with wording such as "For a full walkthrough, see [Guide to X]". A known issue article, which documents a known bug or limitation, should link to its workaround, and the skill says to "keep the chain from problem to solution short."

Leila can therefore point the webhook FAQ at the complete guide and link the bug page straight to the workaround, without intermediate pages.